The ip-legal `cold-start-interview` skill in Anthropic's claude-for-legal repository sets a strict rule for probing integrations. Claude is to report ✓ only if an MCP tool call actually succeeded. A connector that is configured but untested gets ⚪ and a one-line how-to for confirming it. The skill says never to report ✓ based on `.mcp.json` declarations alone, since doing so "misleads users into thinking something is wired up when it isn't."